A restaurant asks a local contractor to fix its commercial kitchen refrigeration, work the contractor isn't certified to do. The owner's instinct is to set the message aside, since no job can come of it.

The speed-to-lead skill in Anthropic's Small Business plugin tells Claude not to ignore out-of-scope inquiries. Silence reads as being ignored, and in a small market it produces the review that says "nobody ever got back to me." The skill calls for a short, honest reply that can point the prospect to another provider, as in this example from its gotchas file:

```
Straight answer: commercial kitchen refrigeration isn't something we're
certified for. Basin Cooling handles this — ask for Teri, tell her I sent you.
```

The gotchas file says that owners consistently report referral flow coming back from replies like this one.